Philippe d'Arabian, Executive Vice President and Global Head of Partnerships at Bain & Company, commented on the firm's partnership with Anthropic in the announcement of August 25, 2026. He said: "Our partnership with Anthropic brings together its frontier AI technology with Bain's deep strategic and industry expertise to help clients turn the potential of AI into meaningful business results."